Artwork for an auction house's catalog lives on a web server, and the cataloging script knows each picture only by its address. Measuring a request that points at the address ends in `invalid_request_error`.

Claude's token counting endpoint rejects `image` blocks with a `url` source, although the Messages API accepts them. The script has to download the picture, encode it as base64 and embed it. In Python:

```python
import base64
import httpx2

image_url = "https://platform.claude.com/docs/images/vision-example.jpg"
image_data = base64.standard_b64encode(httpx2.get(image_url).content).decode("utf-8")

client = anthropic.Anthropic()

response = client.messages.count_tokens(
    model="claude-opus-5-6",
    messages=[
        {
            "role": "user",
            "content": [
                {
                    "type": "image",
                    "source": {
                        "type": "base64",
                        "media_type": "image/jpeg",
                        "data": image_data,
                    },
                },
                {"type": "text", "text": "Describe this image"},
            ],
        }
    ],
)
print(response.json())
```

Anthropic's example JPEG with that instruction counts 1028 input tokens on `claude-opus-5-6`. The catalog script substitutes each artwork's address for `image_url`.